# Timeline of a Zoom Video SDK Session on Windows

The Zoom plugin's Windows Video SDK guide shows a fixed order of calls in its console example. Each stage is listed here with details from the plugin's minimal example and the matching check from its five-point checklist for callbacks that don't fire.

**Before `main()`.** The minimal example includes windows.h, zoom_video_sdk_api.h, zoom_video_sdk_interface.h and zoom_video_sdk_delegate_interface.h, and uses the `USING_ZOOM_VIDEO_SDK_NAMESPACE` macro. Its delegate, the class that receives callbacks, overrides `onSessionJoin()` and `onError(ZoomVideoSDKErrors err, int detail)`. Check that all delegate methods are implemented.

**Creation.** `CreateZoomVideoSDKObj()` returns an `IZoomVideoSDK*`.

**Initialization.** With the `domain` field of `ZoomVideoSDKInitParams` set to `L"https://zoom.us"`, the program calls `sdk->initialize(params)`. Check the return value to confirm that the SDK is initialized.

**Registration.** `sdk->addListener(delegate)` comes next. Check that the delegate is registered before the join.

**Join.** A `ZoomVideoSDKSessionContext` receives `sessionName`, `userName`, `token` (a JWT) and `audioOption.connect = false`, and it is passed to `sdk->joinSession(context)`.

**Message loop.** The loop now retrieves and dispatches Windows messages. Two checks apply: that `PeekMessage` or `GetMessage` appears on the thread that calls `joinSession()`, and that log output added to the loop prints continuously. A GUI application using standard WinMain already has the loop below, but callbacks fire only if it is really running.

```cpp
while (GetMessage(&msg, NULL, 0, 0)) {
    TranslateMessage(&msg);
    DispatchMessage(&msg);
}
```

**Cleanup.** After the loop, the console example calls `sdk->leaveSession(false)` followed by `sdk->cleanup()`.